**Decision Guide: How to Open a Financial Analysis with Claude**

The best first move depends on what is already settled and what is still uncertain.

**If the question is which data provider to name,** match the integration to the data type. Choose Daloopa for SEC filings and fundamentals. Choose Kensho for comprehensive S&P Global market data and business relationships.

**If the metrics, period and calculation are already known,** send one precise request. An example is: "Using Daloopa, retrieve Microsoft's (MSFT) revenue, operating margin, and free cash flow for Q1 2023 through Q4 2024, then calculate year-over-year growth rates." It identifies the source, ticker, metrics, dates and calculation. A bare "Analyze Microsoft" leaves Claude unsure whether the goal is valuation metrics, operational performance or competitive positioning, and it could pull hundreds of data points across multiple years.

**If the methodology will shape the answer,** ask Claude for a plan before any calculation. Valuations, modeling and multi-company comparisons benefit most, because method choices significantly change their results. Seeing the outline first exposes issues before time is spent computing and confirms that Claude's approach matches what the user expects.

**If the company or sector is unfamiliar,** build incrementally, fetching data first and analyzing it afterward. One such sequence asks Claude to retrieve Amazon's segment revenue for the last 8 quarters and show what is available, then to calculate the growth rate for AWS, and finally to compare AWS growth with Azure's over the same period. Data gaps appear early, before they reach the conclusions, and the analysis can adapt to what is actually there.